`withOptions` is how the Claude Managed Agents (beta) reference custom tool loop, written with the TypeScript SDK, sets `maxRetries` to 10 before reaching `beta.sessions`. The result is stored as `sessions`, and the loop makes four calls on it: `events.send` to answer tool calls, `events.stream` for live events, `events.list` for history and `retrieve` for the session's status.

```typescript
const sessions = client.withOptions({ maxRetries: 10 }).beta.sessions;

await sessions.events.send(session.id, { events: [event] }, { signal });
stream = await sessions.events.stream(session.id);
for await (const event of sessions.events.list(session.id)) track(event);
(await sessions.retrieve(session.id)).status;
```